**Q: How fast did Jamf's Claude Enterprise seats get taken up, and did the company hit its usage target?**

Demand outpaced supply, according to Anthropic's case study on Jamf. The first 1,000 Claude Enterprise licenses were assigned within four weeks, and a waitlist of more than 200 employees built up in days. At the time of the case study, Jamf was expanding to 2,000 licenses. The company had set a 2026 goal of 60% active usage across the organization, and it was already past that goal. The case study separately reports 89% active usage among licensed employees within eight weeks of the company-wide launch.